Knowing a Claude API model ID helps you recognize its Swift counterpart, because the constants are named to mirror the IDs: `claude-opus-5` is written `.opus5`. Selecting such a constant also brings along the model's capabilities, so there is nothing to declare by hand. These are the compiled-in `ClaudeModel` constants of Claude for Foundation Models, a beta package for Apple's Foundation Models framework.